**I'm scripting Claude Managed Agents end to end. Does it matter whether the agent call or the session call goes first?**

It matters: the agent always comes first. A session needs an agent that already exists, so you call `POST /v1/agents`, read the ID from the response, and only then call `POST /v1/sessions` with that ID in the `agent` field. Under the `managed-agents-2026-04-01` beta the sequence looks like this:

1. `POST /v1/agents` returns `{ "id": "agent_abc123", ... }`.
2. `POST /v1/sessions` refers to that agent:

```json
{
  "agent": { "type": "agent", "id": "agent_abc123", "version": 1 },
  "environment_id": "env_abc123",
  "async_tools": { "type": "enabled" }
}
```

The session call references an agent and does not stand in for creating one, so have your script capture the agent ID before it builds the second request.